`compaction_block_misplaced` and `compaction_block_ambiguous` are HTTP 400 codes that the Claude Messages API (`POST /v1/messages`) uses for the position and number of `compaction` blocks in a request. `compaction_block_misplaced` means the block is not the first block of the conversation, or is in a `system` message. `compaction_block_ambiguous` means `messages` holds more than one `compaction` block with content; send only the block that the conversation returned last.